**Q: Hi! My Claude connector has an export tool that normally hands back a file. Some calls don't say that they can take downloads, though. Do I attach the file target anyway and hope for the best?**

No. When a `tools/call` request doesn't declare `download` for the experimental `io.modelcontextprotocol/files` extension in `params._meta`, respond without a download target, the object that tells Claude where to get a file. In the result's `content`, say that no file was delivered and, if you can, where the user can get it.

If the tool can't work without the download, your MCP server should return error `-32021` and not run the tool. Requests of an MCP revision older than 2026-07-28 count as declaring neither `upload` nor `download`, so they get this handling too.